**Q: I'm new to Base44. What can I actually get Claude to do there?**

Anthropic's Base44 case study lists five things Claude enables for users of the platform, where Claude Sonnet was chosen as the default model:

- Turning descriptions into working apps. A prompt like "build me an inventory tracker for my bakery" becomes an app with proper data models and user flows.
- Producing polished, intuitive interfaces that feel ready to use without redesign.
- Refining and debugging apps through natural conversation.
- Generating clean, modular code that properly uses hooks, context and providers.
- Handling meta-tasks, such as writing product requirements and breaking down complex features.

One user described that last kind of use: "I describe all my ideas to Claude and ask it to help me with prompts in Base44."